A maritime lawyer looks at a list of practice types and finds that none describes her work. She would rather not pick the nearest one just to move on.

In the product-legal plugin from Anthropic's anthropics/claude-for-legal repository, the `cold-start-interview` skill lets her say so. For practices such as international arbitration, public international law, amicus-only work, academic consulting, a pro bono panel, tribal court, military justice or maritime, it tells Claude to invite a description in her own words: what she does, for whom, in what jurisdictions and forums, and what the work looks like. Claude is then to build the practice profile from that description, flagging which template fields were filled, adapted, or left empty because they don't apply. The skill's stated reason: "A profile built from a forced fit is worse than a sparse profile built from what's actually true."